**New to Zoom development here. What can a bot built on the Chatbot API actually offer people?**

The Chatbot API is Zoom's bot-level integration, which sends messages under your bot's identity. The Team Chat skill in the partner-built Zoom plugin (in Anthropic's knowledge-work-plugins repository) names six key features. Rich message cards can include headers, images, fields, buttons and forms. Custom slash commands, written as `/commands`, trigger webhooks to your app. Buttons are interactive and produce webhook callbacks. Form submissions let you collect user input. Dropdown selects cover channel, member and date/time pickers. Finally, the skill lists LLM integration, describing it as "Easy integration with Claude, GPT, etc."